# Handoff note for the next operator of our self-hosted workers

You are taking over the environment workers for our Claude Managed Agents setup. We use self-hosted sandboxes, a beta feature in which Anthropic keeps running the agent while tool calls execute on machines we control. An environment worker is the process on our side that claims queued sessions, runs each tool call locally, and posts the result back.

**Routine operations.** Monitoring and troubleshooting these workers covers three kinds of task: reading the queue depth, stopping sessions and workers cleanly, and fixing common failures. The `self_hosted` environment behaves as a work queue, and a session that finds no connected worker stays queued instead of failing, so keep an eye on the queue.

**Memory stores.** Sessions on our environment can use memory stores. Anthropic stores them, and the worker downloads a copy into the sandbox for the session. Supporting them means preparing the host, configuring sync, and dealing with read-only stores and with conflicts. A `memory_store` is also the only resource type these sessions accept: a `file` or `github_repository` resource is rejected with a 400 error.

**Security.** Self-hosted sandbox environments follow a shared responsibility model, so do not assume that either Anthropic or our team carries all of it. Tool inputs and outputs still travel to Managed Agents on Anthropic's side so that the model can decide its next step.

**Transcripts.** A session is a stateful resource, and its transcript persists until you delete it. Running the tools on our hosts does not change that, so transcript deletion is a step someone on this team has to take on purpose.